**Q: When did Anthropic release the Admin API for project tags, and is it generally available?**

Anthropic announced it in the claude.com changelog on Dec 10, 2026, under the title "Admin API for project tags is now available." It was released as a beta. The announcement said the beta was open to eligible Claude Enterprise organizations. The feature lets such an organization set tags on its claude.ai projects programmatically through the Admin API, and its Claude Enterprise usage and cost reports then group by those tags.